Deployment run events are webhook events in Claude Managed Agents (beta) that report the outcome of each run of a scheduled deployment, while Deployment events report changes in the deployment's lifecycle. A `deployment_run` event carries the run ID in `data.id`, and `GET /v1/deployment_runs/{deployment_run_id}` fetches that single run. Neither group follows the started session itself, which you track with session events on the event stream or through webhooks.